**The `--transport` flag and WebSocket MCP servers**

The `--transport` flag of `claude mcp add` in Claude Code does not accept `ws`, so it cannot register an MCP (Model Context Protocol) server whose endpoint starts with `wss://`. Such a server is a WebSocket server, which holds a persistent bidirectional connection. You configure it in `.mcp.json` or through `claude mcp add-json`:

```bash
claude mcp add-json socket-server \
  '{"type":"ws","url":"wss://mcp.example.com/socket","headers":{"Authorization":"Bearer YOUR_TOKEN"}}'
```

Authentication for WebSocket servers is header-only, using either a static token in `headers` or one generated at connect time with `headersHelper`.